**Q: California AG and the CPPA: which one can I pull by RSS in reg-feed-watcher?**

Only the Attorney General, according to the Regulatory Source Catalog for the reg-feed-watcher skill in Anthropic's claude-for-legal regulatory-legal plugin, whose URLs were verified as of May 2026. The California AG's RSS feed is `https://oag.ca.gov/news/feed/729/oag.ca.gov`. It needs no authentication and covers press releases, CCPA enforcement and multistate actions.

The California Privacy Protection Agency (CPPA) publishes CCPA regulations, enforcement and advisories at `https://cppa.ca.gov/announcements/`, an HTML page. No direct RSS URL was located for it, and the catalog gives it a warning flag. The primary channel is the agency's email list, with sign-up on that page. The catalog suggests monitoring the page for changes or using manual entry.